The worker rules of clinical-note-extract, a skill in Anthropic's experimental Claude for Healthcare plugin, fix how tricky wording in a clinical note is encoded. A negated finding gets `presence: absent`. The phrase "no family history of X" becomes `absent` plus `family_member`, a combination a flat enum cannot represent. An indication such as "for DVT prophylaxis" gets `temporality: hypothetical`. A drug class that the note doesn't state is not emitted, and concatenated notes are refused.